Claude Tag, Anthropic's agent for team channels, kept a wrong turn visible while Firecrawl chased a bug in its agent product, where a follow-up question showed the previous answer's results table. Claude first blamed how the frontend polled for results, while flagging the server as a possibility. Testing its own fix showed the bug was still there. Claude kept looking and found the real cause in the agent's backend sandbox, which saved files one folder too deep. Its nine-line fix passed all four production QA checks, and the team closed the frontend pull request instead of shipping it.